**Worked Example: A Weekly TV Campaign Review with Vibe.co and Claude**

Suppose a marketer has connected the streaming TV platform Vibe.co to Claude and wants to review recent results. Three questions from Vibe.co's marketplace listing can structure the session.

The marketer opens with the broad picture: "How did my campaigns do last week, and what's driving my CPA?" CPA is cost per acquisition. Claude can draw on spend, reach, completion rate, conversions and ROAS (return on ad spend), and it can help point out what changed so that the marketer can respond quickly.

Next comes a narrower question: "Which channels and creatives are bringing in the most purchases?" Channel and creative are two of the five available breakdowns, and the others are campaign, geography and device.

A third question looks for idle campaigns: "Which campaigns haven't spent in the last 7 days?"

Among the tools that the connection gives Claude are `query_metrics`, `get_activity_log`, `get_business_rules`, `list_tv_inventory`, `search_locations` and `search_help_center`. For creatives, it has `list_creatives`, `get_creative_details`, `prepare_creative_upload` and `upload_creative`.

If the review prompts the marketer to resume a campaign or raise its budget, an approval step comes first. Vibe.co's listing says that resuming, changing a budget and publishing always ask the user to approve before anything goes live or money is spent, and that any new campaign is saved as a draft. By the listing's account, the whole review is also limited to the advertisers that the marketer's Vibe login can access, since Claude sees no others.